Exceeding the search cap on Claude's web search tool (`max_uses` in the Messages API) shows up in one of two ways, depending on the caller. If the extra search was issued from code execution, that code run terminates with an error. If Claude made the extra call directly, the search's result block, `web_search_tool_result`, is itself an error, and the code it carries is `max_uses_exceeded`.